**`tnl_` identifiers and the domain shown with them**

`tnl_` is the prefix of a tunnel ID for MCP tunnels, a research preview feature of Claude Platform. The Claude Console's tunnel detail page displays the ID and also the tunnel domain, and every deployment needs both, whether or not it uses programmatic access. The domain has two destinations: the proxy's `tunnel_domain` setting and the subject alternative name (SAN) of the server certificate.